**Can't I just edit `workspace_geo` later to move a workspace's stored data to another region?**

No. In the Anthropic Terraform provider, `workspace_geo` is the field inside the `data_residency` settings of the `anthropic_workspace` resource that names the geographic region for workspace data storage, and it is immutable after creation. It can be set only when the resource is created, and a Terraform plan that changes it fails.

There is also no other region to choose: "us" is the only available value, and it is the default when the field is omitted. Where inference runs is a separate matter, governed by `allowed_inference_geos` and `default_inference_geo`.